`hookify:writing-rules` is the skill that the `/hookify:list` command tells Claude to load before doing anything else. The stated reason is to understand the format of hookify rules, which are the markdown files that the hookify plugin uses to pair a pattern with a message. In `plugins/hookify/commands/list.md`, in Anthropic's claude-plugins-official repository, the instruction reads: "**Load hookify:writing-rules skill first** to understand rule format."